**How should I decide which Agent Skills a new engineer gets versus a new sales hire?**

Assign them by role. A role-based bundle is a group of Skills for one organizational role, containing only what that role uses in its daily workflows. It keeps each user's active Skill set focused.

Your engineer's bundle could hold code review, deployment workflows and incident response. The sales hire would get CRM operations, pipeline reporting and proposal generation. Someone joining finance would receive report generation, data validation and audit preparation.

Focus matters because each loaded Skill's name and description compete for attention in the system prompt, and with too many Skills active Claude might select the wrong one or miss a relevant one. A Claude API request also supports a maximum of 20 Skills.